**Maintenance windows and patch releases**

A maintenance window is needed for a self-hosted Claude Managed Agents upgrade because the server is unavailable during the switch between releases. Extracting the new release and copying your settings into it happen before the window opens. A patch release, in which only the third number changes, is lighter: it carries no migration, so the backup and the release-specific "From" changes can be skipped, and Kubernetes servers can stay running.